**Leaving 4.x behind: which newer models keep compaction?**

*We're planning an upgrade and rely on triggering summaries ourselves. What are the choices beyond the 4.x generation?*

Fourteen models outside the 4.x line support on-demand compaction, the Claude API beta (header `compact-2026-09-04`) that returns a conversation summary when you send the `compaction` parameter. By family:

- Opus: `claude-opus-5`, `claude-opus-5-5`, `claude-opus-5-6`
- Sonnet: `claude-sonnet-5`, `claude-sonnet-5-5`, `claude-sonnet-5-6`
- Haiku: `claude-haiku-5-5`
- Fable: `claude-fable-5`, `claude-fable-5-1`, `claude-fable-5-2`
- Mythos: `claude-mythos-5`, `claude-mythos-5-1`, `claude-mythos-5-2`, `claude-mythos-preview`

If you pick `claude-opus-5-6`, note that Claude Opus 5.6 writes long summaries, so set `max_tokens` to at least 16,000 on compaction requests. The Models API, called with the beta header, exposes `capabilities.compaction` for checking a model programmatically.